**Briefing for a security lead: what Tenable Hexa AI does day to day**

Tenable Hexa AI, offered through Claude Marketplace and powered by Claude, divides its work into three kinds, according to its marketplace listing.

*Recurring work.* Hexa AI's autonomous agent fleet can operate on a scheduled cadence. Daily vulnerability triaging, health checks and other routine tasks are handled automatically on that schedule, without human delay. The listing calls a related capability "always-on risk reduction": a team defines autonomous routines, and those routines carry out critical exposure management tasks even during hours when the team is offline.

*Analytical work.* For reasoning about attacks, Hexa AI draws on Claude Mythos. Claude Mythos applies adversarial reasoning to the customer's vulnerability scan data and looks for vulnerability chains that are viable in that customer's own environment. Every chain it surfaces comes with evidence and with a fix that would break the chain.

*Manual chores.* The listing also says Hexa AI removes friction-heavy manual work. Asset tagging and dashboard creation are the two examples it gives of routine operations that Hexa AI executes in seconds.

For a lead deciding where to start, the three kinds map onto different needs. A team that loses coverage overnight would look at autonomous routines. A team with large volumes of scan results would look at the Claude Mythos chain analysis. A team spending staff time on tagging assets and building dashboards would look at the fast execution of routine operations.